A game studio is picking a model for a tool that drafts character dialogue, called through Azure. Claude Opus 5.6 tops the shortlist, and the lead developer is writing down what comes with deploying it before clicking through the portal.

One condition belongs in those notes. On Claude in Microsoft Foundry, Claude Opus 5.6 is among the Covered Models, a group of models that require 30-day data retention. The exception is a customer who qualifies to use them with zero data retention.

Qualification is a question for the account team: any Foundry customer who needs zero data retention asks that team whether they qualify. Unless the studio qualifies, 30-day retention applies to its `claude-opus-5-6` deployment. The model is also hosted on Anthropic only, so it has no Azure-hosted version on Foundry.